# Design note: feature boundaries of a Claude Code gateway deployment

An organization that routes Claude Code through an LLM gateway, its own proxy in front of the model provider, should plan for three groups of features that behave differently from an ordinary local session.

## Outside the deployment

Cloud sessions and Claude Tag are not part of a gateway deployment. Administrators who want cloud sessions turned off use the Admin console controls.

## Tied to a claude.ai identity

Two features need the developer's claude.ai identity. Voice dictation needs it for access to the claude.ai transcription endpoint, and Remote Control needs it to pair a running session with the account. An active `ANTHROPIC_API_KEY`, `ANTHROPIC_AUTH_TOKEN`, or `apiKeyHelper` makes both unavailable. Remote Control also examines the address: with `ANTHROPIC_BASE_URL` aimed at a non-Anthropic host it stays disabled, even for someone signed in to claude.ai.

Recovery follows the same asymmetry. After logging in with claude.ai, a developer regains voice dictation by unsetting the gateway credential. Getting Remote Control back takes unsetting the credential and `ANTHROPIC_BASE_URL` together. The sign-in design matters here, because with company sign-in to the gateway neither feature becomes available.

## Available but off by default

SSH sessions from the Claude desktop app do work with a gateway configuration, on Claude Desktop v1.40609.0 or later. They stay off until permitted hosts are listed in the `sshHostAllowlist` key of the third-party inference configuration, which is where the desktop app reads its gateway routing. Either the user or an administrator can supply that list, so a rollout plan should say who maintains it and confirm the app version in use.